Every flag can be correct and SPIRE Agent can still refuse to hand over a JWT-SVID, the signed token a workload exchanges for Claude API access. The usual reason is location: the caller is a host shell that the SPIFFE Workload API has not attested. Move into a pod that mounts the agent socket and meets the Kubernetes registration entry's selectors (`kubectl exec` works), or on VMs and bare metal switch to the user or process matching the entry's `unix:` selectors. This refusal, the leading failure during verification, appears in `spire-agent api fetch jwt` output as `no identity issued`.